Land surveyors rely on a boundary-report plugin, and their firm's developer is adding a "go live" button that currently prints "Something went wrong" for every refusal. The button calls the Plugins API for Claude Enterprise, `POST /v1/organizations/plugins/{plugin_id}`, to change the served version (the one members get). While the organization's content scanning setting is on, the refusal depends on the target version's `content_scan`:

| `content_scan` | Response |
| --- | --- |
| `status` is `processing` | `409 scan_pending` |
| `completed` with `assessment` `fail` or `unknown` | `400 scan_failed` |
| `errored` with a `reason` other than `scan_unavailable` | `400 scan_failed` |

The button can therefore show "still being scanned" for the 409 and "blocked by the scan" for the 400. A version in any of these states that is already being served leaves surveyors without the plugin, and no earlier version is served in its place.